Two supplier quotes sit in two browser tabs, and a catering company's purchasing agent keeps reading the wrong one. The developer's handler always acts on whichever tab was opened last.

Claude's browser use tool (`browser_toolset_20260801`, added to a Messages API request) covers this case. Its member tools for navigation, capture, pointer, keyboard, timing, page reading, forms, files, diagnostics and scripting all accept an optional `tab_id`. The executor, meaning the application code that drives the browser, should send the call to that tab. When `tab_id` is absent, the call applies to the active tab.

A `get_page_text` input that names a tab looks like this, with a placeholder ID:

```json
{ "tab_id": "<id of the quote tab>" }
```

Tab management works differently: `switch_tab` and `close_tab` require `tab_id`, while `new_tab` and `list_tabs` take no input. The tool isn't currently available in Claude Managed Agents.